# How to look up a tunnel certificate with the Anthropic Terraform provider

These steps read a CA certificate that is attached to a tunnel, using the `anthropic_beta_tunnel_certificate` data source of the Anthropic Terraform provider. That CA certificate is the one to which the server certificate of the gateway in your network must chain. The provider is in public beta, and `terraform init` installs it for any configuration that uses `source = "anthropics/anthropic"`.

**1. Gather two IDs.** The data source requires both as strings. `tunnel_id` takes the ID of the tunnel, which has the form `tnl_...`. `certificate_id` takes the ID of the certificate, which has the form `tcrt_...`.

**2. Declare the data source.** Replace the placeholders with your own IDs:

```hcl
data "anthropic_beta_tunnel_certificate" "example" {
  tunnel_id      = "tnl_..."
  certificate_id = "tcrt_..."
}
```

**3. Decide whether you need extra beta header values.** The data source always sends `mcp-tunnels-2026-06-22` in the `anthropic-beta` header, so that value is present even when the block above sets nothing more. The optional `betas` argument, a list of strings, supplies further values. They are sent on top of `mcp-tunnels-2026-06-22` and on top of the `betas` set on the provider.

**4. Use the results.** Five read-only string attributes come back: `id`, `fingerprint`, `created_at`, `expires_at` and `archived_at`. The `id` attribute holds the certificate's ID in the same `tcrt_...` form that you passed in as `certificate_id`.